Tobias, a museum curator, is writing exhibit labels in Google Docs using Firefox. The Claude panel opens on the side of the page, he types a request to shorten a paragraph, and nothing happens.

In Claude for Google Workspace (beta; Pro, Max, Ultra, Team, and Enterprise plans), this symptom can be caused by Firefox or by a browser with strict tracking protection that blocks the sidebar from talking to the document. Firefox is not supported in this beta: the sidebar loads, but actions do not complete. Tobias should switch to Chrome, Edge, or Safari and open the file there. Someone who sees the same silence while already using one of those three browsers should reload the file and reopen Claude.